**Reading every page of a Claude Code Usage Report**

When a day of Claude Code usage spans more than one page, the Claude API's usage report endpoint (beta) signals it by setting `has_more` to true in its response and supplying an opaque cursor in `next_page`. The client sends that cursor back on the next request, collects each page's `data` records, and stops once `next_page` comes back null. The optional query parameter that accepts the cursor is `page`, and the response object holding these fields is `BetaClaudeCodeUsageReport`.

```bash
curl -G https://api.anthropic.com/v1/organizations/usage_report/claude_code \
    -H 'anthropic-version: 2026-10-21' \
    -H "Authorization: Bearer $ANTHROPIC_API_KEY" \
    -d 'starting_at=2026-07-01' \
    -d 'page=page_MjAyNS0wNS0xNFQwMDowMDowMFo='
```